**Reading a `code_artifact_deleted` response body**

A three-field JSON object with an Artifact ID of `cart_xyz789` and a `type` of `code_artifact_deleted` is what a successful Code Artifact deletion can look like:

```json
{"code_artifact_id": "cart_xyz789", "id": "cart_xyz789", "type": "code_artifact_deleted"}
```

Clients should read the ID from `code_artifact_id`, since `id` is deprecated. The content is removed asynchronously after this body arrives. It is the 200 response of the Claude Compliance API's Delete Code Artifact endpoint, `DELETE /v1/compliance/apps/code/artifacts/{artifact_id}`.